Students who are learning to collaborate with AI need two kinds of understanding: how AI interactions actually work, and how to make those interactions better. One model addresses both needs by describing what people do with AI while also guiding them toward better practice. That model, at once descriptive and normative, is the AI Fluency Framework, and Claude Academy's course on teaching it calls this double role crucial for teachers to understand.